The error `SyntaxError: redeclaration of non-configurable global property` in a Zoom App points to a name clash with the Zoom Apps SDK loaded from its CDN. Code like this triggers it:

```javascript
// WRONG - causes SyntaxError in Zoom's embedded browser
let zoomSdk = null;
zoomSdk = window.zoomSdk;
```

The cause is that the CDN script has already defined `window.zoomSdk`. According to the Zoom plugin's zoom-apps-sdk skill, writing `let sdk = window.zoomSdk` avoids the conflict, and so does importing the `@zoom/appssdk` NPM package, since the clash only affects the CDN approach.